The head of operations at a landscape architecture firm has staff working through courses in Claude Academy. Several of them want to put questions to Claude in the middle of a lesson, and she wants one place to decide whether they may.

That place is Claude in Academy, an organization setting that controls whether an organization's users can use Claude while they learn in Claude Academy. Her firm is on a Team plan, so the setting is available to it; Enterprise plans have it too. An Owner or Primary Owner turns it on or off with a toggle.

Two kinds of organization can't use Claude in Academy at all: those with a HIPAA-ready configuration, and those that run Claude through their own cloud provider.